Two colleagues who design systems for clients are comparing study plans. One is a solution architect designing and building agent systems; the other handles integration and governance questions for very large companies. Anthropic's Claude Certification Program has an architect credential for each kind of work. Claude Certified Architect: Foundations is for solution architects who design and build agent systems with Claude. Claude Certified Architect: Professional is the advanced credential: it covers integration architecture, governance and evaluation, and it is built for the scale of large enterprises. The Professional credential was new in Anthropic's July 23, 2026 expansion, while Foundations already existed. Because every path in the program starts at the foundation level and advances to the professional level, both colleagues begin with a foundation-level certification.